To test whether his AWS keys are valid, a developer on a car-rental FAQ bot has been launching the whole app, sending Claude a throwaway prompt through Amazon Bedrock and reading the stack trace. Each attempt mixes credential problems with bugs in his own code.

A single AWS CLI command checks the credentials without involving the app:

```bash
aws sts get-caller-identity
```

This check is the third and final step of the AWS CLI setup for calling Claude on Bedrock's `bedrock-runtime` endpoint. The two steps before it are installing AWS CLI version `2.13.23` or newer and configuring credentials, either with the AWS configure command or from **Command line or programmatic access** in the AWS dashboard. Once the command shows that the credentials work, he can turn to the SDK he uses for Bedrock, whether an Anthropic client SDK or `boto3`.